"Building with the Claude API" is a course on Claude Academy, at academy.claude.com. Its ten sections run in this order: Accessing Claude with the API, Prompt evaluation, Prompt engineering techniques, Tool use with Claude, RAG and Agentic Search, Features of Claude, Model Context Protocol, Anthropic apps - Claude Code and computer use, Agents and workflows, and Final assessment. RAG in the fifth title stands for Retrieval Augmented Generation.